Three questions sit on a judicial clerk's desk one morning. For the first, she has an exact reference copied from a party's brief. For the second, she remembers only a few distinctive words from an opinion. For the third, she has no case in mind at all, just a point of law that needs authority.

Each starting point matches a way of searching in the Midpage Legal Research plugin, which connects Claude to US case law. With the plugin, Claude can search court opinions by citation, by keywords or by legal issue.

She can therefore give Claude the reference for the first question, the remembered words for the second, and a description of the legal issue for the third. Using the plugin requires a Midpage account.